**Part of a session seems to be missing from the trace**

Opening one trace for a Claude Managed Agents session may reveal only some of its activity. A trace is the record of one request through your system, and a follow-up request sent from a new root trace lands elsewhere. Multiagent orchestration adds a second kind of split, since a session can then have multiple threads. For the complete picture, with every thread included, query your observability platform across traces and group the OpenTelemetry spans on `anthropic.session.id`.